**Q: Say a quarter's results change our thesis and the DCF needs rebuilding. How is that handled when we're running the Earnings Reviewer as a managed agent?**

It is handed off. In the Earnings Reviewer managed-agent template from Anthropic's `anthropics/financial-services` repository, rebuilding a DCF (discounted cash flow model) after an earnings-driven thesis change is done by emitting a `handoff_request` for `model-builder`. The repository's `scripts/orchestrate.py` script takes that request and routes it as a new steering event, the kind of instruction used to direct these managed agents. The Earnings Reviewer's own flow covers the earnings call and filings, the model update and the note draft, while the DCF rebuild is passed to `model-builder` through this handoff.